**Q: Which type do I hand to `.auth(...)` when storing an OAuth token for an MCP server in a Managed Agents vault? I'm on the Anthropic Java SDK.**

Use `BetaManagedAgentsMcpOAuthCreateParams`. It describes an MCP OAuth credential for a vault (the beta Claude Managed Agents store for MCP credentials) and goes into `.auth(...)` on `CredentialCreateParams`. Its builder takes `mcpServerUrl` for the server the credential is for, `accessToken`, `expiresAt` for the expiry time, and `refresh` for the token refresh settings.

```java
var credential = client.beta().vaults().credentials().create(vault.id(),
    CredentialCreateParams.builder()
        .displayName("Alice's Slack")
        .auth(BetaManagedAgentsMcpOAuthCreateParams.builder()
            .mcpServerUrl("https://mcp.slack.com/mcp")
            .accessToken("xoxp-...")
            .expiresAt(OffsetDateTime.parse("2026-04-15T00:00:00Z"))
            .refresh(refreshParams)
            .build())
        .build());
```

The variable `refreshParams` represents a `BetaManagedAgentsMcpOAuthRefreshParams` that you build separately.